# Verification checklist: a form-filling endpoint on the Messages API

Run through this list before shipping a service that fills PDF forms with Agent Skills on the Claude API. Agent Skills are file-based instruction packages that Claude reads on demand, on supported models such as `claude-sonnet-5-6`.

**Request**

- [ ] `container.skills` has an entry for every Skill, each with a `type` and a `skill_id`.
- [ ] The pre-built PDF Skill is referenced as `pdf`. The other pre-built IDs are `pptx`, `xlsx` and `docx`. A custom Skill uploaded through the Skills API is listed in the same place and the same manner.
- [ ] The code execution tool is included. Skills run in its container, so no Skill works through the API without it.

**Environment**

- [ ] No step depends on network access, which the sandboxed container lacks.
- [ ] No step installs a package, because runtime installation is unavailable.

**Expected flow**

- [ ] The team knows the order of the context window: the agent's core system prompt, then a short snippet per Skill (bigquery, docx, nda-review, pdf, pptx and xlsx in a typical lineup), then the conversation.
- [ ] The team expects full instructions to show up only after Claude chooses to read `SKILL.md`, arriving as the stdout of a Bash tool result.
- [ ] The team expects a follow-up read when `SKILL.md` refers to a file the task needs. For "Fill out this PDF based on what you know about me" with `/mnt/uploads/order_form.pdf` attached, the commands are:

```bash
cat /mnt/skills/pdf/SKILL.md
cat /mnt/skills/pdf/forms.md
```

Both files come back as tool results, the second requested only after the first has been read.